The new Organization settings menu in Claude reorganizes navigation without altering what an organization has configured, according to Anthropic's changelog entry of Dec 10, 2026. The entry, which concerns Team and Enterprise plans, puts it this way: "Your settings, permissions, and links stay the same." Those three things are what Anthropic named as unchanged by the new menu.